# Questions and answers on Claude's 100-day tomato project

**Did the run go without incident?**
No. A crash occurred on Day 30, and the Code with Claude session "Claude and Sol the Trophy Tomato" names it as one of its topics.

**What was the result?**
By the account in the session's description, Claude kept a tomato plant alive for 100 days, and human intervention during that time was zero. Day 30 fell less than a third of the way through that period.

**Which part of the system was meant for failures?**
That job belonged to a guardian daemon, a daemon being a background program. The description gives its purpose as "fail-safe recovery."

**How could one conversation last so long?**
The stated answer is "self-compacting context for months-long conversation." Context means the material that a model has in view while it converses, and here it was self-compacting, meaning it condensed itself.

**What connected Claude to the physical plant?**
The description names a "sensor-to-actuator loop." Sensors are devices that take measurements, and actuators are devices that carry out physical actions.

**Apart from the crash, what does the session cover?**
It covers two further things: the architecture of the system in which Claude tended the plant, and "emergent care behavior," which is the term used in the session's description.